**Q: I wrote a listener for the email-agent demo (claude-agent-sdk-demos) as a single exported function. Is one function all the file needs?**

No, a function alone is not enough. Each TypeScript listener file in Anthropic's email-agent demo must export two things. The first is `config`, the listener configuration of type `ListenerConfig`. The second is `handler`, an async function that runs when the listener is triggered. The `ListenerModule` type describes the pair:

```typescript
export interface ListenerModule {
  config: ListenerConfig;
  handler: (data: any, context: ListenerContext) => Promise<void>;
}
```

A file with both exports looks like this:

```typescript
import type { ListenerConfig, Email, ListenerContext } from "../types";

export const config: ListenerConfig = {
  id: "unique_listener_id",
  name: "Human Readable Name",
  enabled: true,
  event: "email_received"
};

export async function handler(email: Email, context: ListenerContext): Promise<void> {
  await context.notify("Notification message", { priority: "high" });
}
```